The `/ip-legal:takedown` skill in Anthropic's claude-for-legal repository has Claude check the `## Matter workspaces` setting in the practice profile, the ip-legal plugin's configuration file for the user's practice. When `Enabled` is `✗`, Claude skips this step. When workspaces are enabled but no matter is active, Claude is to ask: "Which matter is this for? Run `/ip-legal:matter-workspace switch <slug>` or say `practice-level`."